The webinar "Connectors: put Claude to work in the tools you use every day," which Anthropic and Andela scheduled for December 18, 2026, was set to teach how to ask Claude for action. The lesson concerned writing a request with three parts: what to do, where to do it, and what the user wants to review first. Connectors, the session's subject, link Claude to email, calendar, files and chat and let it take action.